Halfway through the approval request for a building-code checker, a Python developer reaches the field `user_profile_id` and tries the architecture firm's internal customer number. The field expects something else. In Linked billing, a Claude Platform OAuth beta feature that bills Claude API requests to a customer's Claude organization, it takes the ID of a user profile, the record in the developer's organization that represents the firm. The Anthropic Python SDK creates one:

```python
client = anthropic.Anthropic()

profile = client.user_profiles.create(
    name="Example Customer Inc.",
    external_user_details={"reference_id": "cust_2abc3def"},
)

print(profile.id)
```

The internal customer number goes in `reference_id`. The returned `id` looks like `uprof_01HV9Z`, and that value is what the pushed authorization request to `auth.claude.com` sends as `user_profile_id`. Store it with the firm's record, because calling `create` again makes a second profile.